One number sits at the top of a museum audio-guide company's cost sheet: total Claude API spend divided by total tokens. It matches no published price, because it blends a nightly batch job that writes exhibit scripts with live visitor questions answered by a different model.

Realized rates from the Usage and Cost Analytics API come from grouped reads. Both endpoints get the same dimensions, so each cost row has a matching token row:

```
GET /v1/organizations/analytics/cost?group_by[]=model&group_by[]=service_tier&group_by[]=token_type
GET /v1/organizations/analytics/usage?group_by[]=model&group_by[]=service_tier
```

`model` and `service_tier` belong on both reads. Where prices differ by `context_window`, `speed` or `inference_geo`, those are added to both as well. `token_type` goes on `/cost`. The developer uses the same date range for the two calls, drops the `priority` rows because their token cost reads zero, and divides each amount (in cents) by its matching count.